**Troubleshooting Rate Limits API calls (Claude Admin API)**

The Rate Limits API reads an organization's rate limits and manages workspace limits.

**The key that I use for one workspace doesn't work.** Keys limited to a single workspace, workspace keys included, can't call these endpoints. Switch to a Console Admin API key or an access token with the `org:admin` scope. An organization-scoped personal or service account key is also valid, but it can do only what its user or service account is permitted to do.

**I have an Admin API key, yet the SDK doesn't seem to use it.** Check what `ANTHROPIC_API_KEY` contains. Both the CLI and the SDK's default client, such as Python's `anthropic.Anthropic()`, look for the Admin API key in that environment variable.

**I can't create an Admin API key.** An individual Claude Console account can't make one. Set up an organization first at `platform.claude.com/settings/organization`. For organizations on the claude.ai Team plan, the Admin API isn't offered at all.

**I'm on Claude Models on Google Cloud (Anthropic managed).** The endpoints that read limits are callable there. Replace `https://api.anthropic.com` with that platform's base URL, and send its credentials in place of an Admin API key.

**A workspace's list is missing limits that I expected.** The workspace endpoint returns only overrides, meaning values stored on the workspace itself, unless asked for more. Pass `include_inherited=true` to see inherited values as well. Each limit's `source` field tells the two apart: `{"type": "workspace"}` marks an override and `{"type": "organization"}` marks a value inherited from the organization.